A telecom billing team is filling in a change ticket: "What does our model host need before agent sessions can be scanned for risky behavior?" They run self-hosted Claude Managed Agents, where that scanning is called risk detection. It works with four inference providers, and two of them have an additional step.

| Inference provider | Extra step |
| --- | --- |
| Claude API | None listed |
| Amazon Bedrock | None listed |
| Claude Models on Google Cloud (Google managed) | Allow `publishers/anthropic/models/claude-haiku-5-5:structured_outputs` in the `constraints/vertexai.allowedPartnerModelFeatures` organization policy |
| Microsoft Foundry | Map the model ID if the deployment's name differs from it |

If the team's traffic goes through Microsoft Foundry, the ticket should compare the deployment name with the model ID and add a mapping when they don't match. On Google Cloud, the ticket should request the organization policy entry exactly as written above.